# Worked Example: Styling a Gaming Presentation with Midnight Galaxy

Suppose a team is preparing slides about a new game. In the theme-factory skill of Anthropic's anthropics/skills repository, the Midnight Galaxy theme lists gaming presentations among its best uses, alongside the entertainment industry, nightlife venues, luxury brands and creative agencies. The steps below apply the roles that the theme file, `skills/theme-factory/themes/midnight-galaxy.md`, gives to each color and font.

1. **Lay down the base.** The team starts from Deep Purple, `#2b1e3e`, which Midnight Galaxy designates as its rich dark base.
2. **Add the mid-tone.** Where a slide needs a middle tone, the team uses Cosmic Blue, `#4a4e8f`. The theme calls this color its mystical mid-tone.
3. **Set the headers.** Each slide's header goes in FreeSans Bold, the theme's header font.
4. **Set the body.** Paragraphs and bullet points are body text, so they use FreeSans.
5. **Color the text.** Silver, `#e6e6fa`, is the color that the theme assigns to text, and it also serves for light highlights.
6. **Place accents.** For any element meant as an accent, the team picks Lavender, `#a490c2`, the theme's soft accent color.

On the finished slide, a FreeSans Bold header and FreeSans body copy appear in Silver against a Deep Purple base, with Cosmic Blue as the mid-tone and Lavender marking the accents.